**Q: Suppose the rule I'm diffing is over a year old and trips one of policy-diff's warnings. Where is Claude supposed to look, and for what?**

A rule more than 12 months old is one of the red flags that the policy-diff skill in Anthropic's claude-for-legal repository treats as a sign that a rule may not be in force. When any such flag appears, the skill tells Claude to check through a research MCP, through web search if it is enabled, or in the Federal Register docket. Claude looks for delays, stays, injunctions, rescission proposals, vacatur or amendments. If the check is possible and the rule is confirmed in force, Claude proceeds with the diff against the policy library.